Nadia, a platform engineer, is generating types from the response of the beta List Events endpoint for Managed Agents on Amazon Bedrock, `GET /anthropic/v1/sessions/{session_id}/events`. One type puzzles her, because it describes a client reporting back on a tool from the agent's own toolset.

The type is `BetaManagedAgentsUserToolResultEvent`. It is defined as the event that a client sends with the result of an agent-toolset tool execution. It is valid only on `self_hosted` environments, where the client rather than the server executes sandbox-routed tools.

That definition comes with a caveat for Amazon Bedrock. There, a tool call that goes to the sandbox normally gets a `user.tool_result` event, and clients cannot send `user.tool_result` or `agent.tool_result`. Nadia's reader should handle both types, since the result of a built-in tool call can appear as either.